**Q: I keep an allowlist of models per platform in our config. For the advisor tool on Claude Models on Google Cloud (Anthropic managed), what goes under Fable and Mythos?**

Put three versions under each family. Under Fable, list Claude Fable 5.2, Claude Fable 5.1 and Claude Fable 5. Under Mythos, list Claude Mythos 5.2, Claude Mythos 5.1 and Claude Mythos 5.

Leave Claude Mythos Preview off. It appears in the advisor tool's model list for the Claude API, but not in the one for Claude Models on Google Cloud (Anthropic managed), so copying your Claude API allowlist would add a model that isn't listed there. These entries cover the Messages API, where the advisor tool (an executor model consulting a higher-intelligence advisor model mid-generation) is in beta.